Ben, a frontend developer sending a patch to the Anthropic SDK for TypeScript, takes two shortcuts. He tells the compiler that a lookup can never come back empty, and he prints a class's name in a log line by asking the object for it at run time. A reviewer marks both as Important.

The reviewer is applying the repository's own rules in `REVIEW.md` of anthropics/anthropic-sdk-typescript. The first shortcut is a non-null `!` on `Map.get()`, which is flagged in `src/` or `packages/*/src/`. The `!` asserts that a value is present, and the instruction is to handle the missing key instead. The second is `constructor.name` of an SDK class used in a header, log or error. The stated reason is that bundlers rename classes.

Ben adds handling for the absent key and takes `constructor.name` out of the log line.